A consultant has just cloned the repository and wants the shortest path from a fresh checkout to a page in his browser. Anthropic's Deal Desk workshop, a Claude Managed Agents sample, is provisioned once, and its `starter/` and `solution/` apps share the resources. He copies the example environment file, fills in `ANTHROPIC_API_KEY`, and runs the setup script:

```bash
cp .env.example .env
# Fill in ANTHROPIC_API_KEY.

./bin/setup.sh
cd starter && bun install
```

`setup.sh` provisions the environment, the sub-agents, the coordinator agent (at v1, with no roster of sub-agents), the memory store and the files. It then writes the IDs back into `.env` and copies that file into each app. To start the app, he runs `bun dev` inside `starter/` and opens http://localhost:3000.